To get only the old server running after restoring a self-hosted Claude Managed Agents database on Kubernetes, first ask whether the deployment autoscales. If so, stopped servers stay stopped through an ordinary `helm upgrade`, and a dedicated two-step procedure for autoscaled servers is what starts them. The deployment command itself runs in the old archive's top directory and targets the server chart, leaving the sandbox chart for later. It names the `cma-server` release and namespace, the `cma-server-values.yaml` file, and the chart path `kubernetes/server/chart`:

```bash
helm upgrade cma-server kubernetes/server/chart --namespace cma-server -f cma-server-values.yaml --wait
```